Refreshing a sales deck from call notes, getting three design-forward takes on a single slide, and producing a presentation on a chosen topic from one's own PowerPoint template are tasks a user can ask for in Claude. All three are given as sample requests in the Claude marketplace listing for Plus AI MCP. In those samples the call is with ACME Corp, the slide is number 3, and the topic is the history of ChatGPT.